CLI, the command-line interface, is the surface, and Engineering is the department, that Anthropic's changelog assigns to a Claude Code feature for viewing uncommitted changes beside the conversation while Claude edits. Both labels appear on the entry for the diff panel, which a user opens in fullscreen mode by toggling the `/diff` command.